**Redrawing the screen after resuming a Claude stream**

The screen redraw replaces what the user sees with the joined reply, meaning the saved text combined with the resumed text. It is needed when an app removes the last word of its saved text before resuming an interrupted Claude Messages API stream. That word has already been displayed, and on Claude 4.6 and later models, where this text-only resume method works, the continuation may begin with the same word or with a different one. The app should therefore overwrite the displayed text instead of appending to it.